### Clearing a domain filter without getting a 400

*Our admin screen lets people remove every blocked site for a Claude Managed Agents agent. When the last one goes, we send `[]` and the update fails. What should we send?*

Send `null`, or leave the field out. Either one means that the `web_search` or `web_fetch` tool has no domain restriction of its own. An empty array returns a 400 `invalid_request_error`, because `allowed_domains` and `blocked_domains` must each hold 1 to 64 domains, with no duplicates and 1 to 255 characters per domain.

```json
{
  "type": "web_fetch",
  "name": "web_fetch",
  "enabled": true,
  "blocked_domains": null
}
```

Limits set elsewhere still apply: the organization's domain restrictions on the Console's Capabilities page, and the environment's `allowed_hosts` under `limited` networking.